Picture a script that sits idle for most of a minute, then sends 40 Claude API calls back to back under a limit of 60 requests per minute (RPM). The minute's total is under 60, yet rate limit errors can still come back. The cause is enforcement over shorter time intervals: the Claude API might apply 60 RPM as 1 request per second, a pace that a short burst of requests can exceed.